A red deploy job greets the on-call developer of a parking garage chain's occupancy assistant. He doesn't know whether to remove the release and reinstall or simply retry, since a colleague started the job.

The release is a Claude Enterprise MCP tunnel on Helm, and its history helps decide:

```bash
helm history mcp-tunnel -n mcp-tunnel
```

If the output shows only a failed revision 1, the first install failed. This is the one case in which rerunning setup involves uninstalling: run `helm uninstall mcp-tunnel -n mcp-tunnel`, then install the chart again. The uninstall keeps the `mcp-tunnel` Secret, which must stay because it can hold a certificate authority (CA) already on the tunnel.

If an upgrade failed instead, the release stays installed, and he runs the same `helm upgrade` again. The commands assume the name `mcp-tunnel`; an install with another name substitutes its own.